# Fix, wait, back off or hold: sorting Security posture failures

Each error from the Compliance API's Security posture endpoint (`GET /v1/compliance/organizations/{organization_id}/security_posture`) calls for one of four responses. The error body is the one used across the Compliance API, so the status, `error.type`, `error.message` and, for a 503, `error.details.error_code` settle the choice.

**Fix the request or the key.**
- 400 `invalid_request_error`: `anthropic-version` is absent or invalid, a query parameter was sent, or the Compliance API is not enabled for the parent organization. Correct whatever `error.message` names.
- 401 `authentication_error`: the key is missing, unrecognized, or neither a Compliance Access Key nor an Admin API key. Put a valid Compliance Access Key in `x-api-key`.
- 403 `permission_error`: usually the key has neither `read:compliance_org_data` nor `read:org_audit`. Either scope will do.

**Wait for `retry-after`.**
- 429 `rate_limit_error`: two limits apply, the shared Compliance API limit and a lower one for this endpoint. The message tells which is exhausted.
- 503 `overloaded_error` with the code `posture_evaluation_failed`: no result could be produced. Retry after the wait. If later runs hit it again for one organization, contact Anthropic support once.

**Back off exponentially.** A 503 without an `error_code` and a 504 `timeout_error` are temporary failures.

**Hold, and investigate.** A 404 `not_found_error` should not be retried at once, and it does not show that the organization is free of failed controls. Its body is identical for every cause and for a path that does not exist, so check both groups:
- *The ID:* not a UUID; a nonexistent, deleted or parent organization; one under another parent; one that a single-organization key does not cover.
- *Availability:* not on Claude Enterprise; Security posture unavailable, as for a Claude Console organization; the page turned off; the endpoint not serving the organization; or a failed availability check, after which a later request can succeed.